**My update to a Managed Agents session came back with `budget_not_raised`. What did I do wrong?**

You most likely set the spend ceiling too low for what the session has already used. In the Claude API's beta Update Session endpoint (`POST /v1/sessions/{session_id}`), the `budget` object's `max_list_cost` can't be lowered to a value equal to or below the list cost the session has consumed so far. Such a request is rejected with reason `budget_not_raised`.

Matching the consumed amount exactly also fails. Suppose the session has used a list cost of "2500" (amounts are in cents, so $25): lowering the limit to "2500" or "2000" is refused. Pick a value above the consumed list cost.